Console sign-in for Claude for Microsoft 365 displaces an existing credential setup. If the add-in gets its gateway or Foundry credentials from Microsoft Entra ID or a bootstrap endpoint, members who sign in to the organization managed in the Enterprise Admin Console stop using that setup. The admin should set up Microsoft sign-in, which connects with the work account signed in to Office, beforehand. If that can't be done, or if members use Excel, PowerPoint, or Word on the web, the admin keeps the existing setup and leaves sign-in off. With sign-in on, those members may need a token or key that doesn't renew.